**Q: I just heard there's a Finance plugin for Claude Cowork. Is it only a journal entry tool?**

It covers more than that. The Finance plugin streamlines finance and accounting workflows ranging from journal entries and reconciliation to financial statements and variance analysis, and it is meant to speed up audit prep and month-end close. It ships with the `/journal-entry` skill plus seven other close-week skills, so eight in all. These skills come already structured to read source documents and produce a structured accounting record, which makes them a starting point for tasks such as extracting ASC 606 revenue recognition fields from executed contracts in Claude Cowork.